**If I follow a crisis link from Claude, the helpline gets my chat so they have context, right?**

No. Anthropic doesn't send your Claude conversations to crisis helplines or to Koko, the nonprofit that provides the safety plan tool. Neither has any information about what you've discussed with Claude, and neither has any details about your account. A helpline responder therefore won't know what you wrote in Claude unless you choose to tell them. They will ask some questions to understand your situation, and you stay in control of what you share. You can also remain anonymous, since there is no requirement to give your name or identifying details.